**A teammate suggested a "dreaming session" for our fragmented agent memory. I'm nervous. Will it rewrite what we've got?**

Your existing store stays untouched. In Claude Managed Agents, where memory stores are in beta, a dreaming session consolidates fragmented content and puts the result in a separate, new output store rather than modifying the original. It's one way to condense memory before a store reaches its 10,000-memory limit.

Two steps remain for you afterward. Switch your sessions over to the output store, then archive or delete the original. Neither choice can be reversed: archiving makes the old store read-only with no unarchive, and deleting permanently removes it with all of its memories and versions.